**Does campaign-review in the AdWhispr plugin only report numbers, or can it change things too?**

It does both. The `campaign-review` item in the AdWhispr Ads & Marketing Agent plugin reviews, manages and optimizes the user's own ad campaigns, according to the plugin's Claude marketplace listing. The order matters in that description: real performance numbers come first, and then come the changes that follow from them. The listing names four kinds of change, which are budget changes, pausing, resuming and targeting changes.